Jonas builds a seating-chart editor for event planners on a Model Context Protocol (MCP) server. He would like the editor to be on screen early, receiving the guest list while the model is still writing out the tool's inputs, instead of appearing only after the call finishes.

MCP Apps, interactive interfaces rendered inside the chat host, make this possible through UI preloading. A tool that supports MCP Apps carries a `_meta.ui.resourceUri` field in its tool description, and that field points to a `ui://` resource:

```json
{
  "_meta": {
    "ui": {
      "resourceUri": "ui://events/seating-chart"
    }
  }
}
```

The address above is Jonas's own example. Since the pointer is part of the description, the host can preload the resource before the tool is even called. That early load enables features such as streaming tool inputs to the app.